Answers in a beekeeping forum's helper bot should be brief. When `claude-opus-5` refuses a question and a backup model steps in, though, the developer wants a ceiling on how much that backup writes. Her current approach trims the text after it arrives, which shortens the post but not the token count.

The limit belongs in the request. Server-side fallback, the Claude API beta feature (header `server-side-fallback-2026-07-01`) that retries a refused request on another model, accepts settings on each entry of the `fallbacks` field. Two of them cap an attempt: `max_tokens` and `output_config.effort`. Setting either one on an entry limits what that fallback model writes. Because each attempt is billed at the prices of the model that ran it, less output from the backup means a smaller charge for that attempt.